**Q: When did Anthropic redesign Claude projects, and what problem was the redesign supposed to fix?**

Anthropic announced redesigned Claude projects on September 17, 2026, under the title "Projects redesigned: from folder to conversation." The new experience launched in beta in Claude Code. The motivation Anthropic gave was the manual effort of running several sessions on one build: managing them used to require the user to divide the work, juggle handoffs and stitch the results back together. In a redesigned Claude Code project, the user instead describes what needs to get done, and Claude manages the work.